The value `user_actor` shows up in Anthropic's Admin API when you read the example response for looking up one API key by ID. It is the `type` member of the object `{"type": "user_actor", "user_id": "user_01WxYzAbCdEfGhJkMnPqRsTu"}`, where it is paired with a `user_id`. That object is the `principal` field of the `APIKey` returned by Retrieve API Key (`GET /v1/organizations/api_keys/{api_key_id}`), a call that must be authenticated with an Admin API key.